`ClaudeOrchestratorDisconnected` is a critical-severity sample Prometheus alert for Claude Code self-hosted environments, which are in public beta on Team and Enterprise plans. It covers the orchestrator, the optional autoscaling process that starts runners as sessions queue, and fires when that process cannot reach the Anthropic control plane. The `connected` metric must read `0` for 2 minutes. The rule is a starting point to tune.

```yaml
- alert: ClaudeOrchestratorDisconnected
  expr: claude_code_self_hosted_orchestrator_connected == 0
  for: 2m
  labels: {severity: critical}
  annotations:
    summary: "Orchestrator {{ $labels.pod }} cannot reach the Anthropic control plane"
```